A finance director reviewing a proposal for an AI feature says that friendlier text is fine, but she wants to know whether more people finish the task. Her team searches for a company that tracked completions.

Intuit tracked them for TurboTax. After powering federal tax explanations with Claude, the company observed an increased conversion rate for successful federal tax filings. Anthropic's case study on Intuit lists this as improved conversion rates for completed federal tax filings, and says the integration drove more customers to successfully file their taxes in 2024.

The case study calls the outcome a win-win for customers and Intuit. The team should present it as Intuit's observation about federal filings, reported alongside higher customer ratings on helpfulness.